**`claudeAiImport.bannerBehavior` in Claude Desktop v18.57950.1**

`claudeAiImport.bannerBehavior` is a Claude Desktop managed configuration setting that affects the import prompt. Release v18.57950.1 (2026-12-08) changed its unset behavior. When the setting had no value and import was on, Claude now showed the import prompt once it found earlier sessions on the device. Setting `claudeAiImport.bannerBehavior` to `off` keeps the prompt off.